**Reference card: what stayed, what disappeared and what failed quietly in Claude Desktop v18.19841.1**

This card is for people who support third-party (3P) deployments of Claude Desktop. Each entry describes behavior introduced on 2026-12-01.

**Stayed longer than the retention period: some Code sessions.** If the app could not clean up a session's conversation history, it kept the session. The next attempt came about a day later, or earlier when the app restarted.

**Stayed on disk: crash dumps.** On devices that block essential telemetry, app crashes and some errors were logged on the device and not sent. Crash dumps, which can hold conversation text, remained on disk until they were logged. The diagnostic report also gained details of recent app crashes and errors.

**Traveled in part: designs and slide decks.** Under `claudeAiImport.exportEnabled`, an export began to include them (beta). Two conditions governed the import: the new computer had to allow them, and the user had to choose "Import as my own". Comments and script-saved data did not come along.

**Disappeared on removal: imported designs and slide decks.** Removing that import deleted them, together with any changes made since the import.

**Failed quietly: Cowork's workspace on Windows.** Because it took memory as needed, it could start on a computer that was low on memory. A later shortage could make a command fail after a long wait or stop the workspace, and usually no message mentioned memory.